**In Python, I usually log `response.text` when a call fails. Any reason to do it differently for Claude's revoke call?**

The Python `httpx` pattern for ending a sign-in connection (signing in with Claude, a Beta Service) keeps the response body out of logs. It raises with only the status code and the `error` string:

```python
import os
from pathlib import Path

import httpx

response = httpx.post(
    "https://auth.claude.com/v1/oauth/revoke",
    json={
        "token": os.environ["USER_REFRESH_TOKEN"],
        "client_id": "clid_01ABcDeFgHiJkLmNoPqRsTuV",
        "client_assertion_type": "urn:ietf:params:oauth:client-assertion-type:jwt-bearer",
        "client_assertion": Path(os.environ["CLIENT_ASSERTION_FILE"]).read_text().strip(),
    },
    timeout=10,
)
if not response.is_success:
    try:
        error = response.json().get("error")
    except ValueError:
        error = None
    code = error if isinstance(error, str) else ""
    raise RuntimeError(f"Revoke failed: {response.status_code} {code}")

print(response.json()["revoked_connection_ids"])
```

The client assertion is read from a file and stripped of surrounding whitespace, and `token` is the user's newest refresh token. On success, `revoked_connection_ids` lists the connection that ended; an empty list means nothing was unlinked.